**About one nightly run in ten dies with a JSON decode error while reading grades from the Claude model that judges our eval. Should I write a repair regex?**

Fix the request instead. When a judge is merely told in prose to reply with only JSON, its written explanation tends to include unescaped quotation marks, and that breaks the parse often enough to matter. Use structured outputs on the Claude API: pass a JSON schema in `output_config.format` on the judge call. A schema for a score and its reasoning could be:

```json
{
  "type": "object",
  "properties": {
    "score": {"type": "integer"},
    "explanation": {"type": "string"}
  },
  "required": ["score", "explanation"]
}
```

One condition applies: the parse is deterministic when the response's `stop_reason` is `end_turn`, so check that field before you read the grade.